Two ways of giving Claude the same PDF carry different compliance status. Sending the document inline in a Messages API request is covered, whereas uploading it with the Files API and citing its `file_id` is not. The status that turns on this distinction is the HIPAA eligibility of PDF support on Claude Platform.